**A nightly job that goes quiet**

Consider a nightly report agent in Claude Managed Agents (beta) whose model is retired one afternoon. That night's run fails, and no sessions start on the nights that follow. Having updated the agent earlier in the week wouldn't be enough on its own, since the schedule continues to use the old agent version until someone moves it. The piece to move is the scheduled deployment: point it at the new agent version, ideally ahead of the model's retirement date.